**Turning async tools back off after the session has started**

*I created a Claude Managed Agents session with async tools and now regret it. Which update call disables them? Python.*

There isn't one. `async_tools` is create-only in both directions: no session update removes it from a session that has it, and no update adds it to a session that lacks it. The choice is made in the create call, where the field sits next to `agent` and `environment_id`:

```python
session = client.beta.sessions.create(
    agent=AGENT_ID,
    environment_id=ENVIRONMENT_ID,
    async_tools={"type": "enabled"},
)
```

To get an agent that waits for its tool results before doing anything else, create a new session and leave `async_tools` out, which gives it `{"type": "disabled"}`. The existing session keeps async tools for as long as it lasts.